A docx or pptx produced during an eval of a Claude app appears only as a download chip in the full hill-climbing report viewer of the claude-api skill, because it falls under the attachment kind `file`. Other artifacts are displayed in place with a Hide/Show toggle. Preformatted `<pre>` output is used for `json` and `text`, the browser's native viewer for `pdf`, a sandboxed scrollable iframe for `html`, and inline display for `image` and `svg`. The runner selects among them with the `kind` field:

```json
{"kind":"pdf","ref":"baseline/inputs/case_3.pdf","alt":"source doc"}
```